**If I switch from Claude Sonnet 4.5 back to Claude Sonnet 4, can I keep using the 1M context beta?**

Switching back won't help, because the retirement hit both models. On April 30, 2026, Anthropic retired the 1M token context window beta (`context-1m-2025-08-07`) for Claude Sonnet 4.5 and Claude Sonnet 4. From that date the header had no effect on either model, and requests exceeding the standard 200k-token context window returned an error. For 1M tokens of context, Anthropic directed developers to Claude Sonnet 4.6 or Claude Opus 4.6. On those two models the 1M window is included at standard pricing, and no beta header is required.